**"injection failed" (HTTP 502) in Claude Tag's federated agent access**

An HTTP 502 whose reason begins "injection failed" usually means the token exchange was refused by AWS, Google Cloud, or your authorization server. Claude reports it in a Claude Tag thread when a request can't be sent with a federated credential. It differs from a response produced by your gateway or by the cloud API itself. Those responses reach Claude as is and show whatever status the other side returned.